Volunteers at a town library photograph bookshelves, and an app asks Claude for the pixel position of a requested spine. The upload code already shrinks every photo to the size the model accepts. Next month brings donated tablets with different cameras and possibly a different Claude model, and the developer fears nobody would notice if highlights began to slip.

That fear is justified. Resizing before upload protects coordinates only while the pipeline keeps producing the right sizes. A new image source, or a move to a model on another resolution tier (standard or high-resolution, each with its own image limits), can quietly bring back server-side resizing.

Adding this field to each image block in the Claude Messages request makes the change visible:

```json
"transformations": { "oversized_image": "error" }
```

A marked photo that would be resized is then rejected with a 400 `invalid_request_error` naming its dimensions and the largest dimensions that fit.